**Token management in plugin MCP configurations**

Token management, in the plugin-dev plugin's mcp-integration skill, consists of three things to do and three to avoid when a Claude Code plugin configures a Model Context Protocol (MCP) server. Authors should use environment variables for tokens, document the required variables in the README, and let the OAuth flow handle authentication. They should not hardcode tokens in configuration, commit tokens to git, or share tokens in documentation.